# Troubleshooting: errors and surprises when removing a telemetry destination workspace (Claude API)

This entry covers the Claude API call `DELETE /v1/organizations/telemetry_destinations/{destination_id}/workspaces/{workspace_id}`. The call takes one workspace off the workspace list of a telemetry destination, which is a target that receives spans from workspaces.

**The call returns 404.** The API answers with 404 when the workspace named in the path isn't on that destination's list. Check that the `wrkspc_...` value belongs to a workspace that is listed, and that the `tdst_...` value points to the destination you meant.

**The call returns 400.** Look at the destination's `workspaces.type`. When it is `all`, the destination has no workspace list, so there is no entry to delete and the API responds with 400. The endpoint works only on a destination that has a list.

**Spans began arriving after the removal.** The destination's list works under `exclude`. Taking a workspace off an `exclude` list makes its spans start going to the destination, so new spans are the expected result.

**Spans stopped arriving after the removal.** The list works under `include`. A workspace removed from an `include` list no longer sends its spans to that destination.

**The workspace is archived, and you suspect that caused the failure.** Archived status is not a barrier, because the endpoint accepts archived workspaces for removal too. If the request for an archived workspace fails with 404, check whether the workspace is on the list. If it fails with 400, check whether the destination's `workspaces.type` is `all`.